Eleven dollars covers 3 million input tokens and half a million output tokens when input is billed at $2 and output at $10 per million. Sent through the Batch API, which discounts both by 50%, the same volume costs $5.50. Those are the rates of Claude Sonnet 5.6. An estimate that involves prompt caching needs three more of that model's per-million-token prices: $2.50 to write to the 5-minute cache, $4 to write to the 1-hour cache, and $0.10 to read from the cache. Other Claude models have their own cache read prices.